Access Transparency, the audit record of manual views by Anthropic personnel, applies to prompt and response content from two sources: the Claude Messages API and Claude Code sessions. Further conditions narrow that set. The API or feature must be marked ZDR eligible, meaning zero data retention covers it. The product or platform must be listed as covered in the Surface eligibility table. None of the feature's exclusions, such as data in customer-owned storage on Claude Platform, may apply.